No single number describes how much an organization's token usage may grow per minute on every Claude model, because the permitted increment (the step) and the minimum ceiling (the starting amount) differ between models and can change. A developer who needs current figures can look at the 429 error message itself. For a Claude API ramp limit error, the message usually gives the ramp limit now in force, along with the step and the organization's rate limit.